Twenty-four hours replaced one hour as the default wait before a required restart in third-party (3P) Claude Desktop deployments on 2026-09-04, with v1.46388.1. From that release, device management could also supply the value. A served value for the window is overridden when a device-management profile sets any app-behavior key at all, so administrators using that kind of profile should include the window in it. The key to include is `relaunchEnforcementHours`.